Jonas is building an internal tool in which a colleague clicks a skill that costs many tokens and sees which file to edit. So far he has searched folders by skill name and sometimes picked the wrong file.

In the TypeScript Agent SDK, `getContextUsage()` reports the file itself. Entries in `agents` and `skills.skillFrontmatter` can carry `path`, the absolute path of the file that defines the agent or skill. The field requires Agent SDK v0.3.304 or later.

```typescript
const usage = await q.getContextUsage(); // q is the Query from query()
for (const skill of usage.skills?.skillFrontmatter ?? []) {
  console.log(skill.name, skill.path ?? "no defining file");
}
```

The path is on the machine where Claude Code runs. It is absent when no file defines the entry, for example an agent passed through the `agents` option or a skill built into Claude Code, so Jonas needs a fallback for those.